Immediate, next sprint or next quarter is the priority attached to every suggested action in this marketing report. The action also comes with high, medium or low ratings for both expected impact and implementation effort, a statement of what to do, and a reason tied to a specific insight from the data. That is the format Anthropic's Marketing plugin sets for recommendations in its `performance-report` skill, part of the knowledge-work-plugins repository.